**First thing to run in Claude Code on a new project?**

Run the `/init` command:

```
/init
```

Claude Code scans your codebase and takes note of the project structure, the dependencies, the commands and the coding patterns it finds. It then summarizes those findings in a file named CLAUDE.md. The command's hint in the terminal describes it as "Initialize a new CLAUDE.md file with codebase documentation". That file matters beyond the first session, because Claude automatically reads CLAUDE.md in future conversations, so the overview that `/init` produces carries forward into later work on the same project.